**Q: Couldn't an MCP server just scope `tasks/list` to the current session? That seems like the obvious fix.**

It was possible once, but SEP-2567 removes sessions from the Model Context Protocol (MCP). SEP-2663, the Tasks Extension proposal created on 2026-04-27, argues that `tasks/list` scoping therefore cannot be defined: with sessions gone, there is no other natural scope that a server can define unilaterally. Task IDs do not fill the gap. They can be unguessable handles that a server recognizes one at a time, but a server cannot reliably correlate two unrelated handles to the same caller without additional state. The three methods that the extension introduces are `tasks/get`, `tasks/update`, and `tasks/cancel`. For present requirements, consult the current MCP specification.